# Questions and answers: the cowork-plugin-customizer skill

**What does cowork-plugin-customizer actually do? I came across the name in an Anthropic repo.**

It is a skill inside the cowork-plugin-management plugin, which lives in Anthropic's knowledge-work-plugins repository on GitHub. The skill is a set of instructions that Claude follows, and its job is to adapt a Claude Code plugin to one organization's tools and workflows.

The skill covers two starting points. One is a generic plugin template that nobody has set up yet, which Claude configures for the first time. The other is a plugin that has already been configured, which Claude tweaks and refines. Its description lists trigger phrases such as "customize plugin", "set up plugin", "tailor plugin" and "modify plugin configuration".

---

**I assumed the plugin customizer skill would work anywhere Claude runs, remote containers included. Is that right?**

No. The cowork-plugin-customizer skill needs the Cowork desktop app environment, with access to two mounted plugin directories, `mnt/.local-plugins` and `mnt/.plugins`. Claude looks for the plugin's source files there.

When the plugin's directory can't be found, the skill takes the likely cause to be that the conversation is running in a remote container. It instructs Claude to abort at that point and give the user this message: "Customizing plugins is currently only available in the desktop app's Cowork mode."

---

**How does the customizer find a plugin's files?**

The cowork-plugin-customizer skill has Claude search both mounted plugin directories for a folder whose name contains the plugin's name:

```bash
find mnt/.local-plugins mnt/.plugins -type d -name "*<plugin-name>*"
```

Here `<plugin-name>` stands for the name of the plugin being customized, and the asterisks let it match anywhere in the directory name. Once the directory turns up, the skill tells Claude to read the files inside so that it understands how the plugin is structured. That reading comes first, before any change is made.

---

**I opened a plugin template and there are words with two tildes in front, like `~~Jira`. I'm new to this. What are those?**

Those are placeholders. In the templates that the cowork-plugin-customizer skill handles, a `~~` prefix marks a customization point, meaning a spot where a generic value has to be swapped for your organization's real one. The skill gives two examples: `~~Jira` becomes `Asana`, and `~~your-team-channel` becomes `#engineering`.

To list them all, the skill has Claude run this search over the plugin's Markdown and JSON files:

```bash
grep -rn '~~\w' /path/to/plugin --include='*.md' --include='*.json'
```

The skill runs this check after it has located the plugin.

---

**How does Claude decide whether to set up a whole plugin or only change one piece?**

The cowork-plugin-customizer skill sorts each request into one of three customization modes, based on whether the plugin still has `~~`-prefixed placeholders (template values awaiting real ones) and on what the user asked for.

1. **Generic plugin setup:** the plugin contains `~~` placeholders.
2. **Scoped customization:** there are no placeholders, and the user named a specific part, as in "customize the connectors" or "update the standup skill".
3. **General customization:** there are no placeholders, and the user wants to modify the plugin broadly.

A default rule settles the overlap. When `~~` placeholders exist, the skill chooses generic plugin setup, unless the user explicitly asks to customize a specific part of the plugin.

---

**If I only ask to change the ticket tool in a plugin that's already configured, I shouldn't get a pile of unrelated suggestions, correct?**

Correct, going by the instructions in the cowork-plugin-customizer skill. A request like that is what the skill calls scoped customization: the plugin has no `~~` template placeholders left, and you named a specific part. The skill tells Claude to read the plugin files to find the relevant sections and work only on those. Scanning the entire plugin and presenting unrelated customization items are both ruled out.

A broad request is handled differently. In general customization, the skill has Claude read the plugin's files to learn the current configuration and then ask you what you would like to change.

---

**One of our plugins still has a `commands/` folder. Does the customizer skip it because those files aren't skills?**

It doesn't skip them. The cowork-plugin-customizer skill calls `commands/` a legacy directory that some plugins include. According to the skill, the Cowork UI now shows those commands alongside skills under a single "Skills" concept.

For that reason, the skill instructs Claude to handle `commands/*.md` files just as it handles `skills/*/SKILL.md` files during customization. If your plugin keeps a workflow as a Markdown file in `commands/`, that file gets the same treatment as a workflow written in a skill's `SKILL.md`.

---

**While Claude is tailoring the plugin for us, can it also rename it after our company?**

Not under the cowork-plugin-customizer skill. The skill flags this rule as important and words it firmly: "Never change the name of the plugin or skill being customized."

The rule reaches further than the visible title. Claude is told to leave directory names alone, to leave file names alone, and to keep the plugin and skill name fields as they are. Customization can replace template values and modify instructions to match your organization, but the plugin and its skills keep their existing names.

---

**My teammates aren't technical. Is the customization process supposed to avoid jargon?**

Yes. The cowork-plugin-customizer skill requires everything shown to the user, including todo list items, questions and summaries, to be written in plain, nontechnical language. Claude is told never to mention `~~` prefixes, placeholders or customization points, which are the internal markers for values a template needs filled in. It should instead describe things in terms of what the plugin can do and which tools the organization uses.

The skill illustrates this with a pair of todo items:

- **Good:** "Learn how standup prep works at Company"
- **Bad:** "Replace placeholders in skills/standup-prep/SKILL.md"

---

**Does the customizer always open by asking me what I want?**

Not always. That step is Phase 0 of the cowork-plugin-customizer workflow, named Gather User Intent, and it applies only to scoped customization (one named part) and general customization (broad changes). Generic plugin setup, which fills in a template, goes without it.

Within Phase 0, the skill checks whether you supplied free-form context, for example "customize the standup skill — we do async standups in #eng-updates every morning". If so, Claude records it, uses it to pre-fill answers in Phase 3, where the todo items are completed, and skips questions you already answered. If not, Claude asks one short, open-ended question through AskUserQuestion, tailored to your request, such as "What changes do you have in mind for the brief skill?"

---

**What is Claude supposed to learn about our company before it edits anything?**

Phase 1 of the cowork-plugin-customizer workflow covers this. The skill has Claude use company-internal knowledge MCPs, meaning connections to the organization's chat, documents and email, to collect what is relevant to the scope of the customization. It lists four kinds of information:

- names of the tools and services the organization uses
- organizational processes and workflows
- team conventions, such as naming, statuses and estimation scales
- configuration values, such as workspace IDs, project names and team identifiers

Detailed query patterns for each category are kept in the skill's `references/search-strategies.md` file. Claude records all findings for use in Phase 3, when the changes are carried out.

---

**So it just searches Slack for context?**

Chat is one of three kinds of sources. The cowork-plugin-customizer skill directs Claude to search three groups of knowledge MCPs, the connections to a company's internal systems, and says what each tends to hold:

1. **Chat/Slack MCPs** for tool mentions, integrations and workflow discussions.
2. **Document MCPs** for onboarding docs, tool guides and setup instructions.
3. **Email MCPs** for license notifications, admin emails and setup invitations.

These searches happen in Phase 1 of the skill's workflow, which gathers organizational context before the list of changes is drawn up.

---

**I take it the todo list isn't one fixed checklist and changes with the kind of customization. True?**

True. Phase 2 of the cowork-plugin-customizer workflow builds a todo list of changes, and its contents follow the mode.

In scoped customization, the list holds only items tied to the section the user asked about. In general customization, Claude reads the plugin files, learns the current configuration, and works out what must change from the user's request. In generic plugin setup, Claude finds every `~~`-prefixed template placeholder and groups the results by theme, using this command:

```bash
grep -rn '~~\w' /path/to/plugin --include='*.md' --include='*.json'
```

The skill asks for user-friendly item descriptions that focus on the plugin's purpose.